**How a Zoom App Is Structured**

A Zoom App is a web app that runs inside the Zoom client: in meetings, webinars, the main client or Zoom Phone. The `zoom-apps-sdk` skill, part of the Zoom partner-built plugin in the GitHub repository anthropics/knowledge-work-plugins, describes such an app as three cooperating parts. The frontend runs in Zoom's embedded browser. A backend handles OAuth and API calls. The Zoom Apps SDK, published on NPM as `@zoom/appssdk`, is the bridge. The skill's guidance is based on @zoom/appssdk v0.16.x, and it gives 0.16.26+ as the latest version.

The frontend reaches the SDK through `config()`, which must be called first and must list every capability the app uses. A capability missing from that list throws an error. Checking `unsupportedApis` shows whether the user's client version is compatible. Since the SDK works only inside the Zoom client, `config()` also throws when the page is opened outside Zoom, and the skill wraps the call with a browser fallback:

```javascript
try { await zoomSdk.config({...}); } catch { showBrowserPreview(); }
```

One app can have two running instances at once, one in the main client and one in a meeting. The SDK methods `connect()` and `postMessage()` keep them in sync, so a user can do pre-meeting setup in the main client and then use it in the meeting.

Developers who want serverless deployment are told to understand the base pattern in the skill's quick start first. The skill then points to Zoom's sample repository zoomapps-serverless-vuejs, at github.com/zoom/zoomapps-serverless-vuejs, which shows a Firebase pattern.